# Design note: protections around the Claude Code CLI connection to VS Code

The Claude Code VS Code extension runs a local MCP server called `ide`, and the Claude Code CLI connects to it. This note covers how access is controlled and where the limits lie.

**Network exposure.** The server binds to the loopback address `127.0.0.1`. Its port is random, falls within 10000–65535, and has no setting that changes it.

**Authentication.** A fresh random auth token is generated each time the extension activates. It is stored in a lock file named after the port, `~/.claude/ide/<port>.lock`. The CLI must supply the token in the `X-Claude-Code-Ide-Authorization` header in order to connect.

**Token storage.** On macOS and Linux the lock file carries `0600` permissions, which limits reading to the user who runs VS Code. The location moves when VS Code is started with `CLAUDE_CONFIG_DIR` in its environment: the file is then written to `$CLAUDE_CONFIG_DIR/ide/`.

**Why there is no TLS.** The transport is plain `ws://`. On a loopback-only socket, any process in a position to capture the traffic is also able to read the token out of the lock file, so encryption would add no protection.

**File contents.** While connected, the CLI includes the editor selection and the active file's path with each prompt. A sensitive file such as `.env` can be excluded with a `Read` deny rule for its path. Claude Code applies that rule to the selected text and to the open-file notice on a best-effort basis only, so the exclusion is not guaranteed.